"Does this study tell us whether people admit they used AI?" asked an editor drafting newsroom guidelines. She had hoped to find a figure on disclosure in Anthropic's AI Fluency Index from February 2026.

It has none. The 4D AI Fluency Framework helps define 24 behaviors, and only 11 of them can be directly observed when people interact with Claude on Claude.ai or Claude Code. The remaining 13 take place outside the chat interface, which makes them much harder to track. Being honest about AI's role in a piece of work is one; considering the consequences of sharing AI-generated output is another. The February 2026 Index measured only the 11. Anthropic called the unmeasured 13 arguably some of the most consequential dimensions of AI fluency and said it planned to assess them with qualitative methods in future work. The editor should not read their absence as unimportance.